# Decision guide: adopting the MCP Tasks extension in a client or host

The Tasks extension of the Model Context Protocol (MCP), defined in SEP-2663 (created 2026-04-27), lets a server return an asynchronous task handle from `tools/call` instead of a final result. The questions below follow the design as accepted; the current MCP specification is authoritative for later changes.

**Which combination gives the full task lifecycle?** Protocol version `2026-06-30` with the client declaring `io.modelcontextprotocol/tasks`. SEP-2663 calls this the canonical case.

**Can my client expect a task every time?** No. The server decides per request, and a server that only ever answers with `CallToolResult` still complies fully. Declare the extension only when your client can process either shape on any augmented request, since clients that negotiate it MUST handle both.

**Must I also work with peers on the experimental `2025-11-25` tasks feature?** If so, you can add an SDK-level shim. Keep both flows implemented in parallel and dispatch on the negotiated protocol version and the declared client capability.

**Do prompts that arrive through a task deserve more trust?** They do not. A task's `inputRequests` bring the server's elicitation and sampling payloads through the client to the user or model. A task is not a higher-trust channel, so a host MUST apply the same trust model it applies to ordinary elicitation and sampling requests.

**Where is an implementation to study?** SEP-2663 names mcpkit (github.com/panyam/mcpkit) as the reference implementation. Read `core/task_v2.go`, then the usage example under `examples/tasks-v2`.